**Q: We fixed our Google SSO email mismatch, and now Claude says we're out of seats, even though we haven't hired anyone. What's using them?**

Ghost accounts are a possible cause. These are the accounts originally provisioned with the wrong email, and they may still exist in your Claude organization and occupy seats after the mapping fix and full sync. If they fill all contracted seats, new logins fail with an out-of-seats error. Contact Claude's Support team to deprovision them, which frees those seats. Once they are removed, people with the corrected email may need to be re-invited or re-provisioned. This cleanup concerns Enterprise plans and Console organizations that use SCIM provisioning with Google Workspace.